**Am I right that the diligence-grid agent doesn't post to Slack itself? And what team settings does it read?**

You are right. The `diligence-grid` agent in anthropics/claude-for-legal never posts directly. Reports are files, and a `handoff_request` tells your orchestrator which channel to route them to. Set the deal channel in the House style section of your team's `CLAUDE.md`. Watch mode classifies uploads against the request-list categories in your corporate-legal `CLAUDE.md`, so re-run `/corporate-legal:cold-start-interview` before wiring watch mode into a live deal. The `grid-writer` worker prepends the work-product header from your `## Outputs` configuration. That header differs for lawyer and non-lawyer reviewers, so confirm it with your legal team before deploying.